**Requirements for a gateway that sits in front of self-hosted Claude Managed Agents model calls**

Teams that route model calls from a self-hosted Claude Managed Agents server through their own proxy or model gateway can build against these requirements.

**R1. Accept `metadata.user_id` wherever the server sends it.** The server includes this request body field on calls to the Claude API, to Microsoft Foundry, and to a model gateway that accepts the same requests as the Claude API. A proxy or gateway that rejects the field on those calls makes every model call fail. The relevant part of the body looks like this:

```json
{
  "metadata": {
    "user_id": "cma-server"
  }
}
```

The server never sends the field to Amazon Bedrock, to Claude Models on Google Cloud (Google managed), or to a gateway that takes another request format.

**R2. Don't require a fixed value.** `cma-server` is a label shared by all servers, so it doesn't single out a deployment, user, or session. Anthropic can use it to count usage on calls that reach Anthropic, even when a proxy has removed `User-Agent`. An operator can set `inference.metadata.user_id` to send a chosen identifier in its place.

**R3. Account for forwarding.** When the gateway passes a call on to another provider, `metadata.user_id` can travel with it.

**R4. Expect ID headers on Claude API traffic.** When the Claude API is the inference provider and `ANTHROPIC_BASE_URL` names your proxy or gateway, up to three headers arrive there on each model call:

```text
anthropic-managed-agents-session-id
anthropic-managed-agents-agent-id
anthropic-managed-agents-environment-id
```

They hold IDs that the server generated, and no setting turns them off. With any other inference provider, the server never sends them.